**Bash sandboxing startup messages**

Several Claude Code messages indicate that Bash sandboxing, which limits the writes and network access of Claude's shell commands, isn't running. `Sandboxing needs WSL2` and `Sandboxing requires WSL2` both call for a move to WSL2. `Sandboxing is disabled for the rest of this session` clears after Claude Code is restarted. When `/sandbox` shows only the **Dependencies** tab, or `/status` lists `Sandbox not running`, fix the underlying reason first and then restart.